**`review` is not `review_due`**

`review` and `review_due` look alike in the Claude Compliance API Security posture response but are not related. `review` is a value of a control's `status`: an automatic control's current value is looser than the recommended value, and the control is rated `failed`. `review_due` is a value of `state` inside the `attestation` object: that attestation's end date has come, so it is no longer in effect. Neither value implies the other, and they sit in different fields.